**Q: Claude Code: anything to confirm a change really works in the running app? And anything for checking against a written spec?**

For the first, Claude Code has a built-in `/verify` skill, which builds, runs and observes the changes in your application. For the second, there's an approach called spec validation: a skill that helps verify each change against a markdown spec kept in the repo and looks to fix violations. Delba de Oliveira listed both among common verification features and approaches in "Building verification loops in Claude Code with skills," dated July 22, 2026.